`org_claude_code_zero_data_retention_disabled` is a Claude Compliance API activity type. It means that a primary owner of the organization disabled zero data retention for Claude Code. As a result, Claude Code content is retained according to the organization's data retention settings. The type can be supplied in the `activity_types[]` query parameter of `GET /v1/compliance/activities` to list only these events.